The `resources` array of `client.beta.sessions.create` mounts uploaded files into a Claude Managed Agents session. In the TypeScript SDK's beta namespace, a file entry has three fields: `type: "file"`, a `file_id` holding the ID returned by `client.beta.files.upload`, and a `mount_path`. The example passes the array next to `agent`, `environment_id` and `async_tools`, using an existing agent, environment and uploaded file.

```typescript
const session = await client.beta.sessions.create({
  agent: { type: "agent", id: agent.id, version: agent.version },
  environment_id: environment.id,
  async_tools: { type: "enabled" },
  resources: [{ type: "file", file_id: file.id, mount_path: "/data.csv" }],
});
```